The sandbox of a Claude Managed Agents session can gain network access as a side effect of a change meant for web search or page fetching. It happens under `limited` networking, where the two web tools, `web_search` and `web_fetch`, return content only from hosts that the environment's list matches. One list serves both purposes, so every host entered to make the tools work becomes reachable from the sandbox at the same time. The setting that carries this trade-off is the environment's `allowed_hosts`.